**A recorded run of a subagent called as a tool**

Calling the `diagnostics` subagent as a tool was tried on the Tamberwick Home support desk in a separate run, one day after the 2026-10-08 baseline-and-fold run. By then the eval had seventeen tasks, and a new baseline was recorded for this second run. Its records, along with a `README.md` of their own, are kept in `examples/support-desk/example-run/as-tool/` of the single-agent-loop-kit repository, `anthropics/single-agent-loop-kit`.